A birdwatching app answers questions about recent sightings with an agent on Claude Managed Agents. Its developer wants to know how heavily the agent leans on the web, so she parses transcripts and tallies lookups by hand.

Searches are already counted. The `session.usage` event includes `server_tool_use`, which holds two counts: `web_search_requests` and `web_fetch_requests`. The event appears in the session stream and in the session's events list, and the same totals are on the session object's `usage` field.

Only the first count answers her question. `web_search_requests` counts the session's web searches. `web_fetch_requests` is informational and currently always 0, since web fetch is not metered. A zero there does not mean that the agent never opened a page about warbler migration, so a chart of fetch activity built on that field would be a flat line whatever the agent did.